Stopping an agent midway through a rubric-graded outcome in Claude Managed Agents (beta) produces an evaluation-end event whether or not grading ever started. A developer who sends `user.interrupt` during the agent's first draft still sees `span.outcome_evaluation_end` on the stream. The exception is a session paused at its budget, which accepts the interrupt but ignores it. In all other cases with an active outcome, the event's `result` reads `interrupted`.